**Q: I assumed I'd have to enable screen reader mode before the Claude Code chat panel in VS Code would talk to my screen reader. True?**

Not on current versions. With Claude Code v2.1.236 or later, the VS Code extension's chat panel works with your screen reader without screen reader mode, so you have nothing to switch on for the panel.

Screen reader mode is the opt-in feature that replaces Claude Code's visual terminal interface with plain, labeled lines. It matters in VS Code when you run Claude Code in the integrated terminal: adding `"axScreenReader": true` to your user settings file applies in any terminal, including that one.